**The skill record in an Agent Skills client**

A skill record is what an agent or tool supporting Agent Skills stores for each discovered skill. It needs at least three fields:

| Field | Description |
| - | - |
| `name` | From the frontmatter |
| `description` | From the frontmatter |
| `location` | Absolute path to the `SKILL.md` file |

The frontmatter is the YAML block at the top of `SKILL.md`. Records go in an in-memory map keyed by `name`, which gives fast lookup during activation, when a skill's full instructions are loaded.